At https://platform.claude.com/docs/en/about-claude/model-deprecations, the "Model deprecations" page of Claude Platform records two kinds of information for every Claude model: its lifecycle status and its retirement commitment. Claude Opus 5 shows what such values look like. Its status is Active (legacy), meaning that it is still available although Claude Opus 5.6 is the current Opus model, and its retirement is set for not sooner than July 24, 2027.